Housekeeping schedules at a hotel group come from a tool built on Claude Platform. After its developer clicks **Verify** in the Claude Console for the company's own AWS KMS key, a colleague spots four access-denied errors in AWS CloudTrail and proposes rewriting the key policy.

Those four entries can be normal with customer-managed encryption keys (CMEK). On Claude Platform and Claude Enterprise, Anthropic checks the key when someone verifies it, attaches it to a workspace, or views it on claude.ai, and each check leaves four expected access-denied errors in CloudTrail. One verification therefore accounts for four.

Before dismissing them, the colleague confirms that each entry has `requestParameters.encryptionContext.associatedData` equal to `Y21lay12YWxpZGF0aW9u`, `userIdentity.accountId` equal to `915198916910`, and the key's ARN in `resources.ARN`. All three must match, because any caller can set the first value.